**How do I get a per-person, day-by-day breakdown for a whole quarter on the Claude for Government tenant Analytics page?**

A quarter is too long for that in a single view. On the **Analytics** page (beta) in the tenant admin portal, **Group by** offers **Organization**, **Product**, or **Model**. Three more options apply only to a range of up to 31 days: grouping by **Member**, combining groupings, and setting **Each row covers** to **Per day**.

To get member-level daily rows, set **First day** and **Last day** to span 31 days or fewer, choose **Member** and **Per day**, and click **Apply**. For a quarter, repeat that for each stretch of up to 31 days.